To make a fraudulent investment in a prominent private technology company look real, scammers sometimes hand over an official-seeming document as evidence of the purchase. In Anthropic's case, receiving one points toward fraud: the person supplying it is very likely running a scam. The document is a fake stock certificate, and Anthropic does not issue stock certificates to members of the general public.